When a litigation matter ends, in-house counsel may want it off the active list while keeping everything known about it. That means recording how it turned out, what the final exposure was and what was learned, then archiving it with the record intact. Anthropic's claude-for-legal repository on GitHub handles this job in its litigation-legal plugin through the matter-close skill, run as `/matter-close` followed by the matter's slug, the identifier that must be supplied.